**Q: If Claude reads network activity twice in a row with nothing loading in between, should the second result repeat the first?**

It shouldn't. In the browser use tool (`browser_toolset_20260801`), `read_network` and `read_console` are incremental: each call covers only the tab's entries since the last read, one line per entry. Requests you already reported stay out of the second result.

A `read_network` line gives the method, URL, status, MIME type, and timing of a request. `read_console` returns log, warning, and error lines. Both are disabled by default, so Claude is offered them only after you turn them on:

```json
{
  "type": "browser_toolset_20260801",
  "configs": {
    "read_console": { "enabled": true },
    "read_network": { "enabled": true }
  }
}
```